A research lab's operations manager, Hana, keeps a shared spreadsheet where colleagues are supposed to note any change to how Claude connects to Google Drive. Nobody fills it in, and she learns about changed settings weeks later.

She can drop the spreadsheet and read the activity feed of the Claude Compliance API instead. Whenever a Google Drive integration's configuration is updated, the feed records a `claude_gdrive_integration_updated` activity:

```
GET /v1/compliance/activities?activity_types[]=claude_gdrive_integration_updated
```

Each entry always includes `integration_id`, which tells Hana which integration was changed, along with the `actor` behind the change. The `folder_id` field is optional and nullable, so a script that reads these entries should group them by `integration_id` and cope with a missing or null folder. Enabling and disabling an integration are separate activity types: `claude_gdrive_integration_created` and `claude_gdrive_integration_deleted`.